A 3D-printing bureau's developer is opening volumes and pods one by one to see which still name the old sandbox API as their parent. Self-hosted Claude Managed Agents on Google Kubernetes Engine (GKE) handles this in the last step of the move to Agent Sandbox `v1beta1`.

An owner reference is the metadata that ties an object to its sandbox. This loop finds volume claims, Secrets, pods and Services whose first owner reference still says `v1alpha1`, and JSON-patches each one:

```bash
for object in $(kubectl -n cma get pvc,secrets,pods,services -o jsonpath='{range .items[?(@.metadata.ownerReferences[0].apiVersion=="agents.x-k8s.io/v1alpha1")]}{.kind}/{.metadata.name} {end}'); do
  kubectl -n cma patch "$object" --type=json -p '[{"op":"replace","path":"/metadata/ownerReferences/0/apiVersion","value":"agents.x-k8s.io/v1beta1"}]'
done
```

Run it in each environment's namespace so that deleted sandboxes don't leave volumes and Secrets behind. If an admission policy refuses the Secret edits, omit `secrets,`. Then, whenever a sandbox from before the move is deleted, delete the Secrets whose names start with `<sandbox-name>-nonce`, or its session can't get a new sandbox.